**How far does the PHP v1 enum change reach?**

*I read that the Claude PHP SDK stores enums differently in v1. Before I audit everything, which parts of my code can I skip? I'm thinking of request building and response handling.*

In v1 of the Claude API PHP SDK (API version `2026-10-21`), a case you pass in is stored as its value. These things stay as they were:

- **Inputs:** `with()` and setters such as `withAllowedCallers()` take either an enum case or its value.
- **Requests:** the JSON that the SDK sends is the same.
- **Responses:** objects that the SDK builds from a response don't change.

The declared property types already described values, so the stored data now agrees with them. Audit only code that reads such a property back and compares it with a case, since that comparison silently turns false.